A support team lead has one agent that fires constantly yet faces a different problem each time, so a small model seems risky and a large one costly. Shahboz Ibragimov met this with Henji, the agent that drafts replies to customer emails for him at Anthropic Japan. In his October 16, 2026 post he said Henji needs as much judgment as Sabaki, his lead-triage agent on Opus, because every customer's email is different. Henji also runs more often than any other agent, all through the working day, so running it on Opus every time would be the most expensive option. He used the advisor strategy in Claude Managed Agents instead: Henji ran on Sonnet, the smaller model, and asked Opus for advice when it reached a decision it couldn't make on its own.